`upstream` and `gateway` are keys to merge into, never to repeat, when editing the configuration of a Claude Enterprise MCP tunnel stack. New `allowed_ips` lines go in without a second `upstream` key: indented under `gateway.config` in `values.yaml` on Helm, or at the top level of `config/mcp-proxy.yaml` on Docker Compose. A `strategy` block joins the `gateway` key that's already there. When `values.yaml` repeats a key, Helm retains only the last block and issues no warning.